**Q: What should I actually type to get Claude Cowork to check for existing patterns before I design an inline filter for search results?**

This prompt runs a pattern consistency audit for that case:

```
Before I propose a new inline-filter pattern for the search results page, find every surface in our product using something similar (chips, segmented controls, dropdown filters, faceted sidebars). For each, show a screenshot or Figma link, note which team owns it and how it performed (engagement or conversion if we have it). Tell me which pattern to reuse and why.
```

It asks Claude for four things: every similar surface, a screenshot or Figma link for each, the owning team with performance where data exists, and a reasoned recommendation on which pattern to reuse.